**Q: An admin is about to enable our Claude Platform federation rule for a second workspace. Our jobs have never named a workspace. Do we need to change anything?**

Yes, they will have to name one. With Workload Identity Federation (WIF), the token minted by `POST /v1/oauth/token` is scoped to a workspace. While your rule was bound to a single workspace, the value was optional: you left it out, and the server picked the rule's sole enabled workspace.

Once a rule is enabled for more than one workspace, or for all of them, the workspace ID becomes required. Send the tagged ID as `workspace_id` in the request body, or set the variable that the Anthropic SDK reads:

```bash
export ANTHROPIC_WORKSPACE_ID=wrkspc_...
```